Suppose a colleague in a Claude Team or Enterprise organization shares a useful skill with you (a skill adds specialized knowledge and workflows to Claude). You can't publish it to the organization, because you didn't create it. The same limit covers Anthropic's built-in skills and anything you installed from your organization's library. Only your own skills qualify, provided your organization's Publishing setting is on, for the "Publish to org" button.